**Finding out who belongs to an organization through the Claude API**

A developer who wants a programmatic roster of an organization's members sends a `GET` request to the path `/v1/organizations/users` on `https://api.anthropic.com`. No query parameter is required, so a request without any returns a page of members at the default size of 20. This operation of the Claude API is named List Users.